**`SessionStart` input fields in Claude Code**

A Claude Code `SessionStart` hook receives the common input fields shared by hooks, plus `source`, and optionally `model`, `agent_type`, and `session_title`. The `source` field reports how the session began, using the matcher's values: `"startup"`, `"resume"`, `"clear"`, `"compact"`, or `"fork"`. This excerpt of the JSON input comes from a resumed session:

```json
{
  "hook_event_name": "SessionStart",
  "source": "resume",
  "model": "claude-opus-5"
}
```